When an RBAC (role-based access control) Group was created, when it was last updated, what its ID is, which roles are attached and how it came to exist are all values that the Anthropic Terraform provider reports and a configuration cannot set. The two times come as RFC 3339 timestamp strings. On the `anthropic_rbac_group` resource these read-only attributes are named, in that order, `created_at`, `updated_at`, `id`, `role_ids` and `source_type`.